The Claude Enterprise seat migration preserves all user data as Standard and Premium seats become usage-based Claude Enterprise seats: conversations, projects, memories and uploaded files remain. Active Claude Code sessions are not changed. Users do notice a disruption during the transition and must log out and back in afterward. Beyond that, the only visible difference in Claude.ai is that the seat type label in their profile may read "Claude Enterprise" instead of "Standard" or "Premium".